`caption-message`, `caption-status`, `caption-enable`, `caption-language-lock` and `caption-host-disable` are the five key transcription events for the Zoom Video SDK for Web named in the Zoom plugin's live transcription guide, in Anthropic's knowledge-work-plugins repository. In that order, they fire when transcription text is received, when status changes, when captions are enabled or disabled, when the host locks the language, and when the host disables captions. Handlers are attached with `client.on`.

```javascript
client.on('caption-status', (payload) => {
  console.log('Caption status:', payload);
});
```